Claude Team plan prices, as they appear in the Claude Help Center's explanation of Team plan billing, are prices for US customers, and they exclude applicable taxes. They are not universal figures: pricing, currency, and tax handling all vary by region. An organization that wants the current Claude Team plan price for its own location can find it at claude.ai/upgrade.